**Q: My TypeScript Agent SDK code reads the turn's result as soon as the state goes `idle`, and sometimes the result isn't there yet. Shouldn't `result` always come first?**

No order is promised. A turn's `session_state_changed` message with state `idle`, meaning Claude Code is waiting for your next prompt, and that turn's `result` message can arrive in either order. Handle the result when the `result` message itself arrives. If a step needs both, record each one and proceed once you have the two.

A separate setting affects the timing of `idle`: `CLAUDE_CODE_BG_TASKS_REPORT_RUNNING` changes whether `idle` waits for background work such as a background subagent or a workflow run. Receiving `session_state_changed` messages at all requires `CLAUDE_CODE_EMIT_SESSION_STATE_EVENTS=1`.